A developer at an airline reseller has a list of questions for travelers: one mandatory yes or no, one pick from three seat types, and an optional add-on that should start switched off. He needs his Model Context Protocol (MCP) server to describe these to the client.

In MCP protocol version 2026-07-28, a form-mode `elicitation/create` request carries a `requestedSchema`, which the client uses to build an input form and validate the response. It is an object schema. Its properties can include booleans, optionally with a `default`, and strings with an `enum`. A property can have a `description`, and the `required` array lists the mandatory fields:

```json
"requestedSchema": {
  "type": "object",
  "properties": {
    "confirmBooking": { "type": "boolean" },
    "seatPreference": {
      "type": "string",
      "enum": ["window", "aisle", "no preference"],
      "description": "Preferred seat type for flights"
    },
    "travelInsurance": {
      "type": "boolean",
      "default": false,
      "description": "Add travel insurance ($150)"
    }
  },
  "required": ["confirmBooking"]
}
```

Only `confirmBooking` is mandatory here.